The effort setting on Claude Fable 5 governs a three-way trade-off among intelligence, latency and cost, and it is the main control for that trade-off. For most tasks, the recommended default is `high`. The other levels serve narrower cases: `xhigh` fits the most capability-sensitive workloads, and `medium` or `low` fits routine work.